**`blocked_domains` and `allowed_domains` on managed agent web tools**

`blocked_domains` and its counterpart `allowed_domains` control which sites a Claude Managed Agents agent can reach with its `web_search` and `web_fetch` tools. They became available on August 19, 2026. A developer set one of them on the tool's entry in the `configs` array of `agent_toolset_20260401`. The same release gave each tool one option of its own: the `web_search` entry accepted `user_location`, and the `web_fetch` entry accepted `max_content_tokens`.